**Weird one: Claude could already POST to a host from our channel. I added an allow entry for it in our Claude Tag Bundle just to be explicit, and now the POSTs fail. An allow rule can't reduce access, can it?**

It can. When the channel's environment (Claude's sandbox) already permits a host, adding an allow entry may remove access, for instance by refusing `POST` requests or by breaking client certificates. The default entry covers only `GET`, `HEAD`, and `OPTIONS` on port 443, which explains the refused `POST` calls.

Any method or port you want to keep working must be listed in the entry's match fields. For your case, in Python with the Claude Tag API (beta, Claude Enterprise only):

```python
import anthropic

client = anthropic.Anthropic()

client.beta.organization.claude_tag.bundles.domains.update(
    "apr_01Tk7mWb4XcQ9dF2yLs8Vn3e",
    bundle_id="capp_011CZkZjLP1cWxj5EtMmdgbq",
    match={"methods": ["GET", "HEAD", "OPTIONS", "POST"]},
)
```